**Q: I run a small shop, and most of my audience finds me on social media or at weekend markets rather than on my website. Can the Email List Growth - Automations.app plugin help me collect subscribers there too?**

According to its listing in the Claude marketplace, yes. The listing names seven channels for capturing newsletter subscribers: social DMs (direct messages), comment keywords, QR codes, offline events, quizzes, referrals and blog traffic. For your situation, social DMs and comment keywords match the social media audience, while QR codes and offline events match the in-person markets. Quizzes, referrals and blog traffic are the remaining routes the listing mentions.